Comparing sales at his two market stalls, a baker gets a chart with two huge blocks that fill the whole picture. His chart of ten pastries has another problem: the bars appear in random order and the best seller is hard to spot.

The graphing skill in Anthropic's claude-tag-data-viz plugin, from the GitHub repository anthropics/claude-tag-plugins, gives Claude a default for each case. With few categories, it caps bar width: "Two bars should not fill the canvas edge to edge." For categorical bars, it ranks them by value unless the categories have a natural order. The pastry chart would be sorted by sales, while a chart by weekday, which has a natural order, would keep its sequence. The skill treats these as defaults that give way when the data argues otherwise.